Three to five concrete recommendations turn competitor research into next steps in the brief that `/competitive-brief` produces. Some are things a team can act on this week, which the skill labels quick wins. Others are longer-term investments in positioning or content, labeled strategic moves. All are meant to be specific, actionable and drawn from the analysis. In the marketing plugin of Anthropic's knowledge-work-plugins repository, the competitive-brief skill places them under the heading Recommended Actions.